The help desk assistant at a community college started with a single tool that returns the current date and time. Its maintainer, who calls Claude on Amazon Bedrock from Python, now has requests for several more tools and fears rewriting his control flow for each one.

His existing loop already fits, because it branches on the stop reason, the value that says why Claude stopped, and not on any particular tool. The same loop handles any combination of tool use and direct responses. These lines, built on his own `chat`, `run_tools` and message helpers, are the core of it:

```python
result = chat(messages, tools=[get_current_datetime_schema])
add_assistant_message(messages, result["parts"])
if result["stop_reason"] != "tool_use":
    break
add_user_message(messages, run_tools(result["parts"]))
```

The `tools` list holds the tool schemas offered to Claude. As he adds tools, the check for `"tool_use"` stays as it is.